Claude Code users whose telemetry is disabled, whether on Bedrock, Vertex or Foundry or through `DISABLE_TELEMETRY`, had a feature turned on for them in release 2.1.110 that supplies context on returning to a session. Opting out is done in `/config` or by setting `CLAUDE_CODE_ENABLE_AWAY_SUMMARY=0`. The feature in question is session recap.